**I thought the MCPJam connector could only look at servers that were already set up. So Claude can't create projects or connect servers through it?**

That belief is mistaken. Claude can browse saved MCP servers through the MCPJam connector, and the tool list goes further than browsing. For projects and their servers it includes `create_project`, `create_project_server`, `connect_project_server` and `cancel_project_server_connection`. It also has `call_server_tool` for calling a tool on a server, `check_host_compatibility` for a host compatibility check, and `create_client` for creating a client. The real limit is about location: the connector accesses hosted MCPJam project resources and does not launch local stdio servers on your computer.